`certificates.caSecret` is the Helm value naming the Secret that holds the certificate authority (CA) and key you supplied to a Claude Enterprise MCP tunnel. To deploy a new CA, work in each cluster, from the directory holding the new `ca.crt` and `ca.key`, and create a Secret under a new name:

```bash
kubectl -n mcp-tunnel create secret generic <new-name> \
  --from-file=ca.crt --from-file=ca.key
```

Record the old Secret's name from `certificates.caSecret`, then set the value to the new name. Replace `mcp-tunnel` if your install has another name.